Katarzyna reviews error handling for a media company's integration. The code that fetches one skill from the Claude API treats every failure the same way and logs "lookup failed", which tells support nothing.

The Get Skill endpoint, `GET /v1/skills/{skill_id}`, lists two error codes of its own: `claude_code_key_creator_not_member` and `organization_on_hold`. Both arrive with HTTP status 400, so the status alone cannot tell them apart. The distinguishing value sits in the response body at `error.details.error_code`.

Those two are not the full range of failures. Like any method, Get Skill can also return the API's general HTTP errors. Katarzyna's fix has three parts: one branch for each of the two named codes, plus a fallback branch for everything else that records the status and body.